Routing is the goal at a fitness equipment brand: when Anthropic staff view content, the record should reach the team that owns the workspace involved, either the storefront chatbot team or the repair guide team.

Access Transparency `anthropic_access` activities on the Compliance API Activity Feed say where the content belongs through four fields:

- `organization_id`: the organization, as a tagged ID (`org_...`).
- `organization_uuid`: the organization, as a UUID.
- `workspace_id`: the workspace, as a string or null.
- `workspace_uuid`: the workspace, as a UUID.

The router needs a fallback, since `workspace_id` can be null and `workspace_uuid` is absent unless the access was scoped to a workspace.

One limit applies if the brand also verifies events against its transparency log (beta), the append-only, signed record of events. `workspace_uuid` isn't among the log's leaf fields, so an inclusion proof does not cover it.